**Why an unlabeled upload may once have had a label (Inference hooks)**

Someone who can edit a document can strip its Microsoft Purview label or swap in another before uploading it, since the label exists only as text inside the file. An AI security server that writes rules on labels is therefore judging the file's own claim. That claim is what `sensitivity_labels` carries in a file frame, the request that Inference hooks sends for an upload under beta file checks in Claude Enterprise.